**`platform_oauth_connection_granted` in the Claude Compliance API**

`platform_oauth_connection_granted` is an activity type in the Claude Compliance API feed, which is read with `GET /v1/compliance/activities`. It records that a member of the organization approved an OAuth app's request to connect. That approval creates a new OAuth connection, and the record's `oauth_connection_id` field holds the tagged ID of the connection that was granted.